Margit administers the laptops of a twelve-person game studio. One artist wants to load a set of Claude Code add-ons from a stranger's GitHub repository and tells her, "It works with Claude Code, so Anthropic must have checked it."

That assumption is wrong. The repository is a third-party plugin marketplace, a catalog of plugins kept by its own author, and Anthropic doesn't review those. Being installable in Claude Code says nothing about whether Anthropic has looked at the contents.

Before anyone at the studio runs `/plugin marketplace add <owner>/<repo>`, Margit and the artist should read Claude Code's "Plugin security and trust" guidance. It explains what a plugin can do on the machine where it is installed and how to review one ahead of installing it, which are the two things Margit needs for her decision.